**Worked example: a question in a Company brain channel**

Claude Tag is Claude added to Slack with connectors to a team's tools. "The Claude Tag guide for startups" (November 13, 2026) calls one use of it "Company brain," aimed at knowledge that otherwise stays in people's heads. Its example setup uses #ask-anything, #company-wiki and #product-questions, connects GitHub, Notion, Google Drive, Linear, Jira, Confluence, Granola and Metabase, and supplies this instruction:

```
@Claude remember for this channel: answer questions from our code, docs and past threads, and link your sources. If sources disagree, check the code, give the current answer, and flag the stale doc. If you aren’t sure, say so and tag the owner. When a thread reaches a decision, record it in [docs location]. Anything going to a client needs a human check first.
```

Suppose a salesperson asks in #product-questions whether a feature exists, using a fresh thread because the setup keeps one question per thread.

1. A Notion page says no and an earlier thread says yes. The instruction directs Claude to check the code, give the current answer with links, and flag the outdated page.
2. If the code leaves the matter unclear, Claude is to say it isn't sure and tag the owner.
3. If the thread settles a decision, Claude is to record it in the chosen docs location. The guide says this can happen the same day.
4. Should the answer be headed to a client, a human checks it first.

Decision log updates, a weekly stale doc check and a repeat questions recap round out the routines.

Campfire, maker of an AI-native ERP for finance teams, has a real channel for sales questions. Its CX (customer experience) channel "exploded in popularity" as sales validated functionality mid-conversation with prospects rather than pinging 10 different people. AI engineering manager Nancy Jin calls Claude Tag Campfire's "central knowledge base."